**Hunting for a "list all jobs" call**

An insurance company's operations console should show every background job that its claims agent has launched in a session. The developer searches the SDK for a method that returns those jobs and finds nothing.

In Claude Managed Agents (beta), each of these jobs is a workflow run: one execution of a program that the agent writes to coordinate many other agents. No endpoint lists workflow runs, so the method doesn't exist. The console has to work the list out from the session's events. Every `workflow_run.created` event announces a run and carries its `workflow_run_id` and `name`. Later status events, ending with `workflow_run.status_ended`, update that run's row. While connected, the console reads these from the session's event stream. After a gap, it lists the session's past events, because a new stream connection doesn't repeat earlier ones.